**Two similar names keep confusing me: `AnthropicClient` and `AnthropicOkHttpClient`. Which one is the field type and which one builds the thing?**

Declare your field or variable as `AnthropicClient`, and create the instance through `AnthropicOkHttpClient`. In the Anthropic Java SDK the two live in different packages: the first is in `com.anthropic.client` and the second is in `com.anthropic.client.okhttp`.

```java
import com.anthropic.client.AnthropicClient;
import com.anthropic.client.okhttp.AnthropicOkHttpClient;

AnthropicClient client = AnthropicOkHttpClient.fromEnv();
```

No extra dependency is needed for `AnthropicOkHttpClient`, because the core `anthropic-java` artifact supplies it. Create a single client for the application and share it. Each client holds a connection pool and thread pools, which are more efficient when requests share them.